# Scheduling the DNS work for a Linked billing launch

Two clocks matter when you publish a Linked billing app, the Claude Platform OAuth beta feature that lets customers link their organizations and be billed for Claude API requests. Publishing can ask you to add a DNS TXT record to prove that you control the app's domain. A DNS change can take up to 48 hours, and the record is good for 30 days, counted from the first time the Claude Console shows it.

**Find out whether you need a record.** Publishing omits **Prove your domain** when domains that your organization proved earlier cover the homepage and all non-local redirect URIs. In that case, the redirect URIs may also be off the homepage's domain. Organizations with invoiced billing prove no domain at all.

**Get the record early.** The **Prove your domain** step in the checklist on the app's page provides it before you publish. Requesting it ahead also surfaces a possible blocker: the dialog box can show a message where the record should be, such as one saying that your organization already has 20 domain names. You can't go further until that is resolved, and Anthropic support is where to ask for help.

**Leave slack for waiting.** A domain that still reads **Not proven** means that the DNS change isn't in effect yet. Close the dialog box, return later, and publish again. For a change to a live app, repeat the same edit. The Console shows the same record until it expires.

**Don't start too early.** If more than 30 days pass and **Check** reports an expired record, click **Get a new record** and add the new one.